Viewing the trace of a Claude Managed Agents (beta) session requires the session ID and the workspace that the API key belongs to. With a key in the Default workspace, open `https://platform.claude.com/workspaces/default/agents/sessions/{session_id}`. A key from a different workspace needs its workspace ID swapped in for `default`. The Rust line below builds that link from a `workspace` variable holding either `default` or the workspace ID.

```rust
println!("https://platform.claude.com/workspaces/{}/agents/sessions/{}", workspace, session.id);
```